The product lead for a dental-clinic scheduling service asks its developer two things before approving a model upgrade: will the bill per token go up, and can the company keep buying through Microsoft Foundry? The service currently runs on Claude Opus 4.8.

Claude Opus 5 answers both. Anthropic released it on July 24, 2026, at $5 / $25 USD per MTok (million tokens), exactly what Claude Opus 4.8 cost, and described it as a step-change improvement over that model. Claude in Microsoft Foundry was one of five launch platforms; the others were the Claude API, Claude in Amazon Bedrock, Claude Platform on AWS, and Claude Models on Google Cloud (Google managed).

The model ID that the developer needs for the switch is `claude-opus-5`.